A volunteer developer is estimating what a food bank's intake assistant costs per completed task on the Claude API. She needs rates and wonders whether the prices in her head will do.

They come last. Her first choice is Anthropic's live Pricing page. If that fetch fails, she notes the failure in her report and derives realized rates from the Usage and Cost Analytics API, dividing `GET /v1/organizations/analytics/cost` amounts (cents) by matching `GET /v1/organizations/analytics/usage` token counts. Individual accounts have no credential for that API, so the reports may be unavailable. In that case she asks the account's owner for current rates.

A recalled price, for any model, may appear only when all three routes are closed and the owner still wants a number. It then carries the label "unverified - from memory" in every table, sentence and code location where it shows up.